**Keeping unattended Desktop runs from waiting on approval**

An unattended scheduled task in Claude Code Desktop can sit waiting on a permission prompt. A trial run avoids most of this: press **Run now** on the new task and approve every prompt with "always allow". You can later inspect or withdraw those approvals on the detail page. That approach doesn't carry over for edits to files in the task's folder, where the approval changes just that one session. A task that edits files should therefore have its own permission mode set to **Accept edits**.